The owner of an online yarn shop wonders whether her promotional email fell short because of its subject line or because of what was inside. Of 2,000 delivered emails, 500 people opened it and 30 clicked.

Anthropic's `performance-report` skill, from the marketing plugin in the knowledge-work-plugins repository, separates these questions with three rates. Open rate is unique opens / emails delivered, benchmarked at 15-30%, and reflects subject line and sender effectiveness. Click-through rate (CTR) is unique clicks / emails delivered, benchmarked at 2-5%, and reflects content relevance and CTA (call to action) effectiveness. Click-to-open rate (CTOR) is unique clicks / unique opens, benchmarked at 10-20%, and shows email content quality for those who opened.

Her open rate is 25%, within range. Her CTR is 1.5% and her CTOR is 6%, both below range, which points at the content.